An IT lead, Rashid, wants a weekly chart of how many tool calls sent to employees' computers traced back to an approval in the Claude app. His draft counts every call that was sent as allowed.

The field he needs is `approval_basis`, on Control blocks (`type: "control"`) with `subtype` `remote_tool_call` in the Compliance API's remote session messages endpoint (`GET /v1/compliance/apps/sessions/remote/{claude_remote_session_id}/messages`):

- `attested`: the server matched the call to an approval from the user's Claude app.
- `carried`: the request was sent as allowed on another basis, which does not show whether a person approved it.
- `ask`: the request was not sent as allowed, including requests to decline a call or to say what became of it.

Rashid should chart `attested`. The field is null when the server sent the request as the session wrote it, and `decision` and `caller_permission_mode` are then null too. More values may be added.